**One MP4 from a raw Zoom YUV file and a raw PCM file**

A single MP4 with picture and sound can be built from two headerless captures in one ffmpeg call. The video input `output.yuv` is described first (here at an example 1280x720), the audio input `audio.pcm` second, and the output options come last:

```cmd
ffmpeg -video_size 1280x720 -pixel_format yuv420p -f rawvideo -i output.yuv ^
       -f s16le -ar 32000 -ac 1 -i audio.pcm ^
       -c:v libx264 -c:a aac -shortest output.mp4
```

This is how zoom-meeting-sdk-windows, the Zoom plugin skill for the Zoom Meeting SDK for Windows in anthropics/knowledge-work-plugins, combines the two streams.